**MCP Roots: implementation guidelines for clients**

Roots lets a Model Context Protocol (MCP) client expose filesystem directories and files to servers; the feature is deprecated as of protocol version `2026-07-28`. Clients that support it have four recommended practices. They SHOULD prompt users for consent before exposing roots to a server, and they SHOULD offer clear user interfaces for managing roots. They SHOULD also validate that a root is accessible before exposing it, and monitor for root changes.